**Reference card: where Claude prompt caching is available**

Prompt caching stores a prompt prefix so that later requests can reuse it. This card covers models, platforms and data retention.

**Model IDs with listed support**

- Fable: `claude-fable-5-2`, `claude-fable-5-1`, `claude-fable-5`
- Mythos: `claude-mythos-5-2`, `claude-mythos-5-1`, `claude-mythos-5`, `claude-mythos-preview`
- Opus: `claude-opus-5-6`, `claude-opus-5-5`, `claude-opus-5`, `claude-opus-4-8`, `claude-opus-4-7`, `claude-opus-4-6`, `claude-opus-4-5-20251101`
- Sonnet: `claude-sonnet-5-6`, `claude-sonnet-5-5`, `claude-sonnet-5`, `claude-sonnet-4-6`
- Haiku: `claude-haiku-5-5`, `claude-haiku-4-5-20251001`

**Platforms with stable status**

The feature is stable on the Claude API, Amazon Bedrock, Amazon Bedrock (bedrock-runtime), Claude Platform on AWS, Microsoft Foundry, and Claude Models on Google Cloud in both its Anthropic managed and Google managed forms.

**Retired models that keep caching prices**

Four models are retired except on particular platforms. Prices are per million tokens, in the order base input, 5-minute write, 1-hour write, cache hit, output.

| Model | Still offered on | Prices |
| --- | --- | --- |
| Claude Opus 4.1 | Claude Models on Google Cloud (Google managed) and Bedrock | $15, $18.75, $30, $1.50, $75 |
| Claude Opus 4 | Claude Models on Google Cloud (Google managed) | $15, $18.75, $30, $1.50, $75 |
| Claude Sonnet 4.5 | Amazon Bedrock (bedrock-runtime) | $3, $3.75, $6, $0.30, $15 |
| Claude Sonnet 4 | Claude Models on Google Cloud (Google managed) | $3, $3.75, $6, $0.30, $15 |

**Zero data retention (ZDR)**

Prompt caching is ZDR eligible, with restrictions for Covered Models. Neither prompts nor Claude's outputs are stored. KV cache representations and cryptographic hashes stay in memory for the cache TTL (the entry's lifetime) and are promptly deleted once it expires.